**Q: How do I block `$.http.fetch` for every mod my users install in Claude Code?**

An administrator has two ways to stop these requests from users' mods (plugins that run code inside Claude Code). The first keeps user-installed mods from loading, using the built-in guard's `allowManagedModsOnly` option in managed settings:

```json
{
  "pluginConfigs": {
    "cc-plugin-sec-default@builtin": {
      "options": {
        "allowManagedModsOnly": true
      }
    }
  }
}
```

The second uses a policy mod, a mod of your own that watches or refuses what other mods do. Hook `http.fetch` in it and refuse requests from users' mods. Give that hook a `.catch` handler that refuses too: Claude Code skips a hook that fails, and the request then goes ahead. The hook doesn't cover programs started with `$.process.run`.